Tomás wrote a nightly job that exports spending caps for a Claude Enterprise organization with several hundred members. The export file always has exactly 20 rows, though he knows many more caps exist.

He is reading only the first page. The Claude API's List Spend Limits endpoint, `GET /v1/organizations/spend_limits`, is paginated. The optional `limit` query parameter sets the maximum number of limits per page; it defaults to 20 and accepts 1 to 1000. The response holds a `data` array of spend limits and `next_page`, a string or null. To continue, he passes the `next_page` string unchanged as the optional `page` parameter, since it is an opaque cursor.

```bash
curl "https://api.anthropic.com/v1/organizations/spend_limits?limit=1000&page=$NEXT_PAGE" \
    -H 'anthropic-version: 2026-10-21' \
    -H 'anthropic-beta: spend-limit-reads-2026-09-26' \
    -H "Authorization: Bearer $ANTHROPIC_API_KEY"
```

The `anthropic-beta` value is required because the endpoint is in beta.